# Decision guide: something is missing on netstandard2.0 in the Anthropic C# SDK

The Anthropic C# SDK ships for modern .NET and for `netstandard2.0`, and its CLAUDE.md expects the same behaviour on every target. The questions below apply when code compiles on one target but not the other.

**Is there an equivalent API that exists on all targets?** Use it. Removing the behaviour from one target at compile time is the option the guide steers contributors away from.

**Does the type ship as a netstandard2.0 package?** Reference the package and do not write a polyfill (a local stand-in for the type). `System.Collections.Immutable` and `System.Threading.Tasks.Extensions` are handled this way.

**Is the API missing with no portable equivalent in use?** Add an internal shim. Existing examples are `src/Anthropic/Shims.cs`, `src/Anthropic/Core/HttpContentExtensions.cs` and `src/Anthropic.Bedrock/LocalShims.cs`.

**Is it an attribute or compiler type that needs polyfilling?** Keep it `internal`. A public copy collides with the polyfills that consumers of the SDK define themselves.

**Is `required`, `init` or `[NotNullWhen]` failing to compile?** Check whether the project links `Shims.cs`. These features and similar ones work on netstandard2.0 through that file. The other packages obtain them by compile-linking it, and a project without the link does not have them.

**Could the project's own settings explain the difference?** Only two settings can be assumed across all of `src/`: warnings count as errors, and nullable reference types are enabled. The rest, including target frameworks, `LangVersion` and `ImplicitUsings`, come from `src/Directory.Build.props` and are overridden by several projects. `ImplicitUsings`, for instance, is off in `Anthropic` but on in most platform packages and in the examples. CLAUDE.md's advice is to follow the project at hand without assuming a value.